Right after the Agility CMS plugin is connected to Claude, one of its skills confirms which account is connected and helps with choosing an instance. The same skill applies when someone asks to set up or get started, or is new to Agility CMS in that chat. Among the plugin's six skills, this one carries the name get-started.